To see only the Plugins created within a time window, a Claude Enterprise organization passes timestamp bounds in RFC 3339 format when it lists Plugins through the Claude API. A lower bound and an upper bound can be used together. On List Plugins (`GET /v1/organizations/plugins`), the lower bounds are `created_at[gt]` and `created_at[gte]`, and the upper bounds are `created_at[lt]` and `created_at[lte]`. All four are optional.

```
GET /v1/organizations/plugins?created_at[gt]=2026-03-14T09:26:53Z
```

Claude Platform (Claude Console) organizations and organizations with HIPAA readiness enabled cannot use the Plugins API.